# Design note: monitoring prompt caching for a Claude API agent

**Problem.** The agent depends on prompt caching, in which the Claude API reuses a byte-identical prompt prefix up to a `cache_control` breakpoint. Error-rate alerts cannot detect a loss of caching, since a request that misses the cache still succeeds. The one consequence is higher cost, and the `usage` fields in each response are the sole ground truth on whether hits occur.

**Risk being addressed.** Caching generally works when first written and fails later through regression. A teammate adds a changing value to the system prompt, ships a feature that edits conversation history, or makes the tool list nondeterministic. From then on every request misses, possibly for months.

**What the monitor records.** For each request in a conversation it stores three counts and compares them with the healthy multi-turn pattern:

- `cache_read_input_tokens`, the tokens served from cache, should match the full prior prefix and increase each turn.
- `cache_creation_input_tokens`, the tokens written to cache, should be modest relative to the conversation, near the previous assistant output plus the appended input.
- `input_tokens`, the tokens billed at full price, should reflect only content after the last breakpoint.

The monitor alerts when reads collapse or when writes stay near the conversation's full size.

**Known limit.** An alert reports that the prefix broke and cannot report the location. Reads are possible only at positions where an earlier request placed a breakpoint, so the read count does not identify the changed byte. The follow-up is a diff of consecutive request payloads or, where the platform provides it, cache diagnostics, the opt-in server-side comparison of a request with the previous one.